**Estimating tickets for a move to Workload Identity Federation. I've got one for setup and one for writing a token-renewal loop in each service. Sound right?**

The second ticket can go for services that use the SDK. Workload Identity Federation, launched on May 4, 2026, authenticated workloads to the Claude API with short-lived OIDC tokens from your own identity provider instead of long-lived static API keys, and it split the work in two.

The developer's part took place in the Claude Console, where you configured issuers and federation rules. The SDK's part was token exchange and refresh, both of which it handled automatically. Put the estimate into the Claude Console configuration.